When cache reads fall partway through a Claude API conversation, look at what differed from the previous request. Was a tool definition edited, or the system prompt? Did `effort`, `speed`, or the thinking configuration get a new value? Was the structured outputs format swapped, which invalidates the cache for that conversation? Each of these counts as a change that invalidates the prompt cache, so the part of the prefix it affects is written afresh.